**Tool reference: the seven MCP tools of GoPlus AgentGuard**

GoPlus AgentGuard, an AI-agent security framework offered as a plugin in the Claude marketplace, lists seven MCP (Model Context Protocol) tools:

```
skill_scanner_scan
registry_lookup
registry_attest
registry_revoke
registry_list
action_scanner_decide
action_scanner_simulate_web3
```

According to its marketplace listing, the framework's tools do four jobs: scanning skills, looking up and managing a trust registry, evaluating runtime actions against policy, and simulating Web3 transactions. The seven names fall under three prefixes, and reading them against those four jobs suggests the following grouping.

- **Prefix `skill_scanner_`, one tool.** The name `skill_scanner_scan` corresponds to scanning skills. The listing also describes the plugin as a security guard for AI agents that blocks malicious skills.
- **Prefix `registry_`, four tools.** The names `registry_lookup`, `registry_attest`, `registry_revoke` and `registry_list` correspond to looking up and managing the trust registry. This is the largest group, with more than half of the tools.
- **Prefix `action_scanner_`, two tools.** The name `action_scanner_decide` corresponds to evaluating runtime actions against policy, and `action_scanner_simulate_web3` corresponds to simulating Web3 transactions.

Four jobs fit under three prefixes because, on this reading, the `action_scanner_` pair covers two of them. Beyond blocking malicious skills, the listing's one-line summary credits GoPlus AgentGuard with preventing data leaks and protecting secrets.